Forced tool use in the Claude API means setting `tool_choice` to `{"type": "any"}` (use at least one tool) or `{"type": "tool", "name": ...}` (use the named tool). Eight models reject it: Claude Fable 5.2, Claude Mythos 5.2, Claude Fable 5.1, Claude Mythos 5.1, Claude Opus 5.6, Claude Opus 5.5, Claude Sonnet 5.6, and Claude Sonnet 5.5. On these models either value returns a 400 with this message:

```text
tool_choice: type "tool" and "any" are not supported for this model.
```